**Q: So Semgrep threw out its pattern-matching scanner and replaced it with an LLM, correct?**

No. Anthropic's case study describes Semgrep's existing technology as the foundation for its AI-powered AppSec (application security), not as something the AI replaced. Two parts of that technology are singled out: a code analysis engine that is fast and deterministic, and a rule syntax that is friendly to large language models (LLMs). Building on them let Semgrep retain the benefits of precise pattern matching while taking advantage of AI's ability to understand code context. The two approaches work together, and Semgrep's AI features use inputs from the company's non-AI analyses alongside information specific to each project.